# Worked example: building a transcript from Bedrock thread events

A developer is building a transcript view on the Stream Session Thread Events endpoint of the Claude API's Managed Agents beta on Amazon Bedrock. This event arrives on the stream:

```json
{
  "id": "sevt_011CZkZGPp1iBcp4kaQSihUm",
  "content": [
    {
      "text": "Summarize claim 2291.",
      "type": "text"
    }
  ],
  "sent_by": {
    "arn": "arn:aws:iam::111122223333:role/ExampleRole",
    "role_id": "AROAEXAMPLEID",
    "type": "role_actor"
  },
  "type": "user.message",
  "processed_at": "2026-03-15T10:00:00Z"
}
```

**Identify the event.** The top-level `type` is read first, because each server-sent event is one of the 39 event types in the `BetaManagedAgentsStreamBedrockSessionThreadEvents` union. Its members include `BetaManagedAgentsBedrockUserMessageEvent`, `BetaManagedAgentsBedrockUserInterruptEvent` and `BetaManagedAgentsBedrockUserToolConfirmationEvent`. This event is a `user.message`.

**Fill in the row.** The `id` starts with `sevt_`. The `content` field is an array of blocks, here a single text block that supplies the words to display. `processed_at` gives the timestamp. The `sent_by` object names the sender: its `type` is `role_actor`, and its `arn` and `role_id` point to an AWS IAM role.

**Show the reply in progress.** The connection was opened with `agent.message` in the `event_deltas[]` query parameter, so best-effort `content_delta` fragments appear while the reply is produced, and the view renders them as a draft.

**Close the draft.** There are two endings. If the final event is produced, its complete content replaces the draft. If an interrupt or an error ends the model request early, there is no final event, and the terminal `span.model_request_end` closes the preview.